**Cutting reasoning short with a marker string doesn't work**

Someone who wants shorter reasoning from Claude might hope to halt generation as soon as a certain phrase shows up in the thinking. The Claude API won't stop there: a string that appears while Claude thinks has no power to end the response. Matching happens only outside thinking, and that rule belongs to the `stop_sequences` request field. For a hard limit that includes thinking, the setting is `max_tokens`.